# Code review: an exported HTML page headed for a Claude Code artifact

A teammate exported a short page about garbled text and wants Claude to publish it from Claude Code as an artifact. These are the two lines under review:

```html
<h1>Caf� menu: why the heading broke</h1>
<p>A lost character shows up as �.</p>
```

**Comment on the heading.** The word was meant to be "Café". What the file holds is the replacement character `U+FFFD`, which is usually left behind where an edit, paste or conversion lost a character. Claude Code refuses to publish a file containing it. Since this file was exported by a person, save it again as UTF-8 and restore the missing letter.

**Comment on the paragraph.** Here the character is intentional, because the page is explaining what it looks like. The literal form still makes Claude Code refuse the publish. Use `&#xFFFD;` in the HTML, and the page displays the character.

**Suggested revision:**

```html
<h1>Café menu: why the heading broke</h1>
<p>A lost character shows up as &#xFFFD;.</p>
```

**Author's question: "Does a refusal like this always need manual work?"** No. In the usual case Claude responds by rewriting the file and publishing again, and you don't need to step in. The manual steps are for a file that you wrote or exported.

**Author's question: "Would an older Claude Code have let it through?"** The publish would have failed there too. Versions before v2.1.267 uploaded such a file with no check, and the server was what refused the publish.